# Timeline: A New Hire's First 90 Days in the `/onboarding` Template

The `/onboarding` skill in the HR plugin (`human-resources`) of Anthropic's anthropics/knowledge-work-plugins repository produces a plan from a template. Its stages run in this order.

**Before Day 1.** The checklist has six tasks. A welcome email goes out with the start date, time and logistics. Accounts are set up for email, Slack and the tools for the role. A laptop, monitor and peripherals are ordered. The new hire is added to the team calendar and recurring meetings, an onboarding buddy is assigned, and a desk or remote setup instructions are prepared.

**Day 1.** The schedule has seven slots:

| Time | Activity | With |
|---|---|---|
| 9:00 | Welcome and orientation | Manager |
| 10:00 | IT setup and tool walkthrough | IT / Buddy |
| 11:00 | Team introductions | Team |
| 12:00 | Welcome lunch | Manager + Team |
| 1:30 | Company overview and values | Manager |
| 3:00 | Role expectations and 30/60/90 plan | Manager |
| 4:00 | Free time to explore tools and docs | Self |

The skill advises against overloading this day, which should center on setup and relationships.

**Week 1.** The new hire completes required compliance training, reads key documentation for the role and has a 1:1 (a one-to-one meeting) with each team member. The person also shadows key meetings, is assigned a first small task or project, and closes the week with a manager check-in.

**Week 2.** According to the skill's tips, deep work starts here.

**Days 30, 60 and 90.** The template holds three role-aligned goals for the 30-day mark, two goals for 60 days and two for 90 days. The skill also advises customizing for the role, since an engineer's onboarding looks different from a designer's.